A researcher named Callum wants to load a large stack of interview transcripts into one chat on his paid Claude plan, and he plans to fill it right up to the advertised number. Two details change his arithmetic. First, the context window, which is the amount of information Claude can work with in a single chat, depends on the model. On paid plans the newest models support up to a 1M token context window, while others support 500K or 200K tokens. Second, a portion of the window is always reserved for Claude's response, so the longest possible conversation is slightly smaller than the full window. Callum should look up his model in the Help Center article "How large is the context window on paid Claude plans?" and leave some margin below that figure.